Contracts, financial reports and source code each point to a different Voyage AI embedding model. Legal tasks go to `voyage-law-2`, finance-related tasks go to `voyage-finance-2`, and code retrieval or agentic coding goes to `voyage-code-4`. Two other needs depend less on subject matter. A collection mixing text with images and video calls for `voyage-multimodal-3.5`, while retrieval at both the chunk level and the document level calls for `voyage-context-4`.